Marisol runs marketing for a small board game publisher and has started paying for ads on Reddit. She wants help from Claude in making sense of the campaigns, and she prefers a tool that looks and advises while she keeps her own hands on the controls.

The Claude marketplace on claude.com lists a plugin for this work: Reddit Ads Optimizer – Automations.app. It comes with nine skills for working on Reddit Ads, and the listing describes them as read-only. That matches what Marisol wants. The budget-pacing skill, for instance, reviews delivery without changing spend.

To get it, she opens the plugin's page at claude.com/marketplace/plugins/reddit-ads-optimizer-automations-app and selects "Add to Claude", a link that opens in a new tab. Among the nine skills are reddit-ads-action-plan, reddit-ads-ads-policy, reddit-ads-budget-pacing, reddit-ads-community-targeting, reddit-ads-landing-page and reddit-ads-objectives-experiments.